A university lab manager sees Claude Code usage on a dashboard but can't tell which workstation each session came from, so she asks students to log their seats in a spreadsheet. Claude Code's OpenTelemetry export leaves out the machine's name and ID by default, and one variable adds them:

```bash
export CLAUDE_CODE_ENABLE_TELEMETRY=1
export OTEL_RESOURCE_INCLUDE_HOST=1
```

Exported metrics and events then carry two more resource attributes: `host.name` for the machine's name and `host.id` for its ID. Both reveal more than they may appear to. A host name often contains a person's name, and `host.id` is a lasting identifier for the machine. If she applies the variable through managed settings, she should tell the people who use those workstations, because Claude Code shows them no notice.